# Questions about the Claude Code terminal prompt after the September 2026 releases

**Why does Ctrl+W delete a different amount of text than before?**
Claude Code 2.1.261 (September 4, 2026) aligned the prompt's word-editing keys with Bash. Ctrl+W deletes back to whitespace, Alt+F and Alt+D stop at the end of a word, and punctuation acts as a word separator.

**Can `keybindingFlavor` bring back the earlier behavior?**
It cannot. The same release removed its effect entirely.

**What happened to the single suggestion when typing a slash command partway through a prompt?**
Version 2.1.265 (September 8, 2026) replaced it with a list of matches. Press Tab to open the list when you are not in fullscreen mode. That update also let a plugin's skill be found by its bare name.

**Why is Claude recommending `/copy`?**
Clipboard commands such as `pbcopy` can fail when they run inside the sandbox. Claude Code 2.1.267 (September 9, 2026) updated the sandbox guidance so that Claude points to `/copy` when this happens.

**What does the `.claude` folder choice in a permission prompt allow?**
It lets Claude edit files in the project's `.claude` folder (or `~/.claude`) for the session. The 2.1.265 release updated the option's wording so that it says this directly.